**MCP tool error messages: two required parts**

An MCP tool error message is the text an MCP (Model Context Protocol) server sends Claude when one of its tools fails. Each message should state what went wrong and what to do next. Claude can't see the code the tool runs, so this text is its only clue about the failure. In a room-booking server, `No room has the ID 612. Call find_available_rooms to look up the room's ID.` covers both parts: the first sentence names the problem, and the second gives the action to take.